**Jumping from Claude Opus 4.1 to Claude Opus 5.6. We control output with a prefilled assistant turn plus `temperature` and `top_k`. What survives?**

Plan to remove both techniques. Prefill means ending the request with an assistant message for the model to continue, and Claude Opus 5.6 answers such a request with a 400 error. That is a breaking change for code coming from Claude Opus 4.5 or Opus 4.1. Use structured outputs or system prompt instructions instead.

The sampling parameters `temperature`, `top_p` and `top_k` can also return a 400 error on Claude Opus 5.6, even when set to their default values. That change affects code from Claude Opus 4.6, 4.5 and 4.1. Omit the parameters entirely, and guide the model's behavior through prompting.